Anthropic's `pdf` skill, at `skills/pdf/SKILL.md` in the anthropics/skills repository, carries a warning marked IMPORTANT about ReportLab, the Python library it uses to create PDFs. The warning says never to use Unicode subscript or superscript characters, such as ₀₁₂ or ⁰¹², in ReportLab PDFs. The stated reason is that the built-in fonts do not include these glyphs, which causes them to render as solid black boxes.